A food-truck locator lets customers ask Claude about today's lineup, using whichever schedule file tops the stored list. On Monday mornings the question errors out with no answer, although the schedule is plainly in the list.

The weekend schedule was uploaded to the Files API with an expiration, and it has passed its `expires_at` timestamp. A Messages request that references such a file fails before inference. The listing is misleading because an expired file keeps appearing in list responses, and its metadata at `GET /v1/files/{file_id}` stays readable, for up to 30 days, with `expires_at` in the past.

The fix is a filter: after listing, compare each file's `expires_at` to the current time and skip any that has passed. A `null` value means no expiration. The field is returned only when the request omits the `files-api-2025-04-14` header.